`@beta_tool` and `@beta_async_tool` are the pair of decorators that the Anthropic Python SDK provides for tool runner tools. The tool runner is a beta helper that executes a tool whenever Claude calls it. `@beta_tool` goes on a regular `def` function. `@beta_async_tool` replaces it when the application uses the async client, and the function beneath it is declared with `async def`.

```python
@beta_async_tool
async def calculate_sum(a: int, b: int) -> str:
    """Add two numbers together.

    Args:
        a: First number
        b: Second number
    """
    return str(a + b)
```